`scope` and `source` both take the user-scope shape in a List Effective Spend Limits row whose limit is the member's own per-user limit. The endpoint is `GET /v1/organizations/spend_limits/effective`, part of the beta Claude API and supported for Claude Enterprise organizations only. An example row contains:

```json
{
  "scope": {"type": "user", "user_id": "user_01WxYzAbCdEfGhJkMnPqRsTu"},
  "source": {"type": "user", "user_id": "user_01WxYzAbCdEfGhJkMnPqRsTu"}
}
```

`source` is the scope that the spend limit was inherited from, and `user_id` is the tagged ID of the member the limit applies to.